**Q: How do I get only the serious bugs out of a Claude Opus 5 code review? Telling it "only report high-severity issues" seems obvious.**

It is obvious, but it can cost you findings. Claude Opus 5 might follow that instruction, or one like "be conservative," literally and report less. Split the job instead: ask the model to report everything it finds, then filter by severity in a separate pass. A full report is workable because Claude Opus 5 reviews code with high precision and recall. It finds real bugs at a high rate per pass, and its additional findings are mostly real issues rather than false positives.